It is the last week of the month, and a freelance bookkeeper with several small clients writes out what remains: finish each client's books for the period, look them over, code the transactions in the bank feeds, reconcile the accounts and send each owner a report. He wants to know how much of that list one Claude plugin claims to handle.

According to its listing in the Claude plugin marketplace, NumbersGame covers five kinds of work:

- month-end close
- book reviews
- bank feed coding
- reconciliations
- client reports

Each item on the bookkeeper's list matches one of those five. The listing describes this as QuickBooks Online and Xero bookkeeping inside Claude, so the match applies to clients whose books are in either product. The same listing says that the work runs through the NumbersGame MCP servers and the NumbersGame Wizard skill.